**Q: I'd love to kick off a brand-new Claude Code session on my home computer from my phone. What do I set up before leaving the house?**

Make a folder on that computer available through Remote Control (Pro, Max, Ultra, Team and Enterprise plans; API keys aren't supported). There are two ways.

In a terminal, run this in the folder and leave it running:

```bash
claude remote-control
```

In the Claude Desktop app, set the Remote Control dropdown to **Continue and start new sessions** or **Only start new sessions**, and leave the app open. If you don't see that dropdown, use the terminal. When your folder is missing from the **Folders** list in Desktop's settings, add it only if you trust it, because Desktop marks every added folder as trusted.

The computer must be awake when you start the session.